**`web_fetch.blocked_domains`**

`blocked_domains` (List of String) belongs to the `web_fetch` entry under `tools.agent_toolset_20260401.configs` in `anthropic_beta_agent`, a resource of the Anthropic Terraform provider. The web_fetch tool never fetches a URL whose host is one of the listed domains or a subdomain of one. Entries are plain hostnames like "ads.example.com", without scheme, port or path, up to a maximum of 64. An empty list is rejected; omit the field in that case. Combining it with `allowed_domains` is not permitted.

```terraform
tools = [{
  agent_toolset_20260401 = {
    configs = [
      { web_fetch = { blocked_domains = ["ads.example.com"] } }
    ]
  }
}]
```